**Added web search, and my code execution handler misses some output**

*My Go type switch matches `BashCodeExecutionToolResultBlock`. Since I added a recent web search version to the Claude API request, some results never reach it. Why?*

Output can arrive as a `CodeExecutionToolResultBlock` instead when another tool in the request lists code execution in its `AllowedCallers`, as `web_search_20260209` and later do by default. In the Anthropic Go SDK, this block has the same `Content.Stderr` and `Content.ReturnCode`. It also has `Content.Stdout`, unless the result is encrypted. Add a second case:

```go
case anthropic.CodeExecutionToolResultBlock:
    switch b.Content.Type {
    case "code_execution_result":
        fmt.Println("stdout:", b.Content.Stdout, "exit:", b.Content.ReturnCode)
    case "encrypted_code_execution_result": // no readable stdout
        fmt.Println("exit:", b.Content.ReturnCode, "stderr:", b.Content.Stderr)
    default:
        fmt.Println("error:", b.Content.ErrorCode)
    }
```